Playwright needs no configuration in cloud sandboxes of Claude Managed Agents (beta), the Anthropic-hosted Linux containers for `cloud` environments. The browser automation library is pre-installed for Node.js and for Python's `python3` interpreter, and the sandbox presets this variable so the packages locate Chromium:

```bash
PLAYWRIGHT_BROWSERS_PATH=/opt/pw-browsers
```

Installing a different Playwright version is a mistake to avoid, because that version would look for a browser build that is not present.